# Mapping Claude Haiku 4.5 coordinates onto a 4K orchard photo

An agricultural app sends a 3840x2160 px aerial photo to Claude Haiku 4.5 through the Messages API. It asks for the number of saplings and the pixel position of a water tank.

**What happens by default.** Claude Haiku 4.5 belongs to the standard resolution tier, which allows a long edge of 1,568 px and 1,568 visual tokens (28×28-pixel patches). The photo exceeds those limits and is downsized to 1456x819 px. Claude reports absolute pixel coordinates for the image it processed, so a marker drawn at those values on the 4K file lands in the wrong spot.

**Taking control of the size.** The app resizes the photo to 1456x819 px itself and remembers the factor, 3840 / 1456 ≈ 2.637. If Claude places the tank at (728, 400), the position on the original is about (1920, 1055). The app also marks the image block with `"oversized_image": "error"`, so a photo that skipped resizing is rejected with an error and never silently shrunk. Downsizing can blur any painted row numbers, and cropping the photo is an option worth considering for that reason.

**How far to trust the point.** The conversion is exact arithmetic on an approximate input. Claude's localization is an estimate, so the app overlays the marker for a person to confirm.

**How far to trust the count.** Hundreds of small saplings are the situation in which Claude's counts are most likely to be off. Crops have a floor too: very small images under 200 pixels, like rotated or low-quality ones, can lead to mistakes or hallucinated details.

An exact inventory is a perfect-precision task, and Claude should not perform those without human oversight. The app labels the figure an estimate and routes high-stakes totals to careful review.